A bike-share company's route-rebalancing agents run on Kubernetes with outbound traffic limited. Firewall rules have changed since the install, and the developer doesn't want to learn mid-upgrade that new agent pods won't boot.

In self-hosted Claude Managed Agents, a sandbox pod refuses to start if it can connect to an address that should be blocked. In the `closed` and `gateway` egress modes, these startup checks can be rehearsed by hand. List the sandbox pods, choose a running one in which no session has run a command, and probe from its `worker` container:

```bash
kubectl -n cma get pods -l anthropic.com/role=sandbox -o wide
kubectl -n cma exec <pod-name> -c worker -- nc -z -w 3 <address> <port> && echo reachable
```

Repeat the probe for each address and port that your mode tests, such as `1.1.1.1` on 53, 80, and 443, or `169.254.20.10` on 53. Whenever `reachable` prints, the startup check would fail.